Relying on someone happening to notice a bogus score is a weak defence while tuning a Claude-powered app against a fixed eval. The `/claude-api hillclimb` workflow schedules the verification so that it always occurs. If a run yields a figure that seems better than it plausibly should be, assume the measurement is broken, and release that assumption only after verifying the figure yourself against the raw per-case results. This routine hand verification is the manual cross-check.